**Q: The "Agent Session Started" comment in my fork of the riv2025-long-horizon-coding-agent-demo shows a runtime ARN that isn't mine. That's only a display problem, correct?**

Correct. LEARNINGS.md in Anthropic's archived AWS re:Invent 2025 demo rates it "Cosmetic only, but confusing." The cause is in `bedrock_entrypoint.py`, where the fallback for `AGENT_RUNTIME_ARN`, the identifier of the AWS Bedrock AgentCore runtime, is hardcoded to the original author's account and runtime ID. The pattern appears in three places, shown here with placeholders:

```python
agent_runtime_arn = os.environ.get(
    "AGENT_RUNTIME_ARN",
    "arn:aws:bedrock-agentcore:<REGION>:<ORIGINAL_ACCOUNT_ID>:runtime/<ORIGINAL_RUNTIME_ID>"
)
```

When the environment variable is unset, the fallback applies, and the GitHub comment shows the wrong Runtime ARN.